Code, design docs, tickets, and chat are forms of existing engineering work that may contain inventive parts. Since all connected tools are available to Claude within a single conversation, it can draw on that material and help the user record those inventive parts directly in Lightbringer. This claim comes from the Claude marketplace listing for the Lightbringer plugin, which covers patent and invention management.